**The server that vanished after changing directories**

Ben, a freelance web developer, connected his dice-rolling server to Claude Code in the morning and it worked. After lunch he opened a terminal in a client's project, and Claude Code showed no sign of the server.

The cause is the folder. Ben's program is an MCP server, which gives Claude callable tools, and he registered it from his `mcp-quickstart` folder:

```bash
claude mcp add --transport http quickstart http://localhost:3000/mcp
```

By default, `claude mcp add` saves the server to local config for the current project folder. Claude Code only sees that entry when it is run from the same folder. Ben moves back into `mcp-quickstart` and runs `claude mcp list` there to check that `quickstart` appears. His other commands for this entry, including `claude -p` prompts and `claude mcp remove quickstart`, also belong in that folder.